**Code review, please: my loop sees `pause_turn`, resends Claude's response unchanged, and sets nothing else. Am I missing anything?**

Half of it is right. The `pause_turn` stop reason means the Claude API paused a long-running turn, and passing the response back as-is in a follow-up request is how Claude picks up the work.

The gap is the container. When the turn uses the code execution tool, the paused response has a top-level `container` object with an `id`, and the continuation request needs that ID in its `container` parameter (in the Python SDK, `container=response.container.id`). If you omit it, the continuation runs in a new container, and the files Claude produced earlier in the turn are lost.